**We pay different rates in two regions for the same model. I assumed there's a `region` key in the Claude apps gateway's price overrides, but I can't find it.**

The row shape has no region key. A row in `pricing.overrides` in `gateway.yaml` replaces list price for one model on one upstream, where an upstream is a configured destination for inference. The row's `upstream` field takes an `upstreams[].name` value.

To get per-region rates, give each region its own named upstream and write one override row per upstream. For example, a row with `upstream: bedrock-eu` and `model: claude-sonnet-4-6` prices Sonnet 4.6 on that upstream, and a second row naming your other regional upstream sets that region's rates.